An independent bookseller and a friend who promotes club nights both want event pages built by Claude, with very different moods. They are looking for named styles they can point to.

A short menu of them sits in `FRONTEND_AESTHETICS_GUIDE.md`, the prompt guide in Anthropic's archived repository `anthropics/riv2025-long-horizon-coding-agent-demo`. Its `<use_interesting_themes>` block gives reference themes for inspiration in three groups. One group is IDE/terminal themes, and the other two read:

```
- Cultural aesthetics: Cyberpunk, Solarpunk, Vaporwave, Dark Academia
- Design movements: Y2K, Brutalism, Memphis, Swiss International
```

Each of these lines has four entries. The bookseller might ask for Dark Academia from the cultural aesthetics, while the promoter might choose Vaporwave, or Y2K from the design movements. Since the block asks Claude to combine established design languages in unexpected ways, either of them could also name two styles together.